Reg-gap-analysis, the privacy-legal plugin's regulation gap skill in Anthropic's claude-for-legal repository, closes its output with a citation-verification note. The note says the citations were generated by an AI model and have not been verified against a primary source, and it warns that AI-generated citations are sometimes fabricated or misquoted. Before relying on them, readers should check accuracy and current status against a legal research tool: Westlaw, the firm's research platform or the issuing authority's website. Citations with `verify` tags carry higher fabrication risk and should be checked first.